**Case study: choosing which of an agent's tools should be strict**

An operations agent on the Claude API, running `claude-opus-5-6`, had many tools, and the team set `strict: true` on all of them. That flag turns on strict tool use, the part of structured outputs that holds tool inputs to their schemas. Requests began returning `Schema is too complex for compilation.`

The team worked through the remedies in their recommended order. First, it sorted the tools by the cost of a malformed input. A tool that modifies orders stayed strict, because a schema violation there causes real problems. Simple lookup tools lost the flag and relied on Claude's natural adherence to their schemas. Second, it flattened the order tool's deeply nested objects, whose optional fields were compounding the complexity. The third option, spreading strict tools over separate requests or subagents, stayed in reserve. Had the agent used Claude 5.5 or an earlier model, cutting optional parameters would also have been on the list.

Keeping a tool strict doesn't remove the need to check `stop_reason`. If a response ends early, a strict call that fails to match its schema is omitted together with the calls following it, and in a stream its block may stay open. After a stop sequence, a refusal or the context window limit, a truncated call can survive if it matches, possibly holding an unfinished value. The agent therefore executes tools only on `tool_use`.

Strict tools go through the same grammar pipeline as JSON outputs and share their qualified eligibility for zero data retention (ZDR). Prompts and Claude's outputs aren't stored. The JSON schema alone is cached, for up to 24 hours since last use, and restrictions apply to Covered Models.